While testing a travel app built on Claude with Amazon Bedrock, a product manager types "What's the weather in San Francisco, California?" The reply is "I'm sorry, but I don't have access to up-to-date weather information." She files it as a bug.

This is the typical response from Claude when it has no tools, because by default it only has access to the information it was trained on. Tool use is the feature that fixes the problem. Tools form a bridge between Claude and external data sources. Her developer adds details on how to retrieve current weather data to the request. Claude then asks the app's server for the weather, the server calls a weather API and returns the live data, and Claude answers the San Francisco question with current conditions.